**`incomplete_content` and `parsed_output` after an unfinished turn**

`incomplete_content` holds a content block that was cut off when the turn was not resumed, for clients using the Anthropic Python SDK's `BetaAutoResumeMiddleware` (the middleware that continues turns which stop early). Such a block does not appear in `content`.

`parsed_output`, available with `parse()` or `stream()`, is `None` while the answer is still cut off. The exception is an answer in which a complete text block came before the cut-off block.